To change one stored value on a named profile in the `ant` CLI (Claude Platform's command-line tool), a developer supplies three things: the setting's key, its new value and the profile's name. Profiles hold sign-ins together with settings such as the workspace. The command that accepts these three inputs is `ant profile set`, written as `ant profile set <key> <value> --profile <name>`. Recording a workspace ID on the `work` profile looks like this:

```bash
ant profile set workspace_id wrkspc_01... --profile work
```